The per-case LLM auditor is Tier 3 of an eval case-set audit, intended for sets beyond a few hundred items. It makes one isolated model call per case with a tight audit prompt, collects a structured verdict from each call and aggregates the results. For N cases, the cost is roughly N cheap-model calls. A developer auditing an eval for a Claude API application uses it alongside Tier 1 (programmatic checks) and Tier 2 (a close read of a sample).